**When does routing make sense for a Claude support bot, and what's the catch?**

Routing is worth considering when the chatbot handles incredibly varied tasks. The component that does it is a separate intent classifier, a step that determines what kind of request the customer's initial query is and routes it accordingly.

The catch is an additional call to Claude, which can increase latency. The query has to pass through the classifier before it reaches the conversation that answers it.

Weigh that delay against how diverse your workload really is. Lighter options come earlier in the sequence: optimizing your prompts through prompt engineering, and adding more tools to the prompt, including prompt chains. Consider those before adding a layer such as a classifier, and see whether they already give you the functionality you need.